**Following one lever through a measured Claude API latency search**

Consider a message thread, the lever that stops a conversation from being re-sent. Suppose it is in the plan of a measured latency search, the staged procedure that weighs many speed changes to a Claude API workload on an eval. Its path shows how any lever outside caching and the model, effort and thinking sweep is handled.

*First stop: a single measurement.* The lever takes its turn in the order given by the workload's profile and is tested once, through the least expensive method able to detect its effect. The reference point is the baseline, meaning the current setup. Changes accepted earlier stay out of the comparison; if they were included, a lever's verdict would depend on its place in the queue.

*Second stop: a label.* The measurement ends in "kept", "can't tell" or "dropped", with one line explaining why.

*Third stop: the combinations.* A combination is a set of changes enabled together. The list opens with nothing enabled. Next comes every kept change that costs neither quality nor money. Each remaining combination is that set with one addition: either a kept change that does carry such a cost, or a "can't tell" change still in play. A message thread rules out some other changes, so the thread and anything it excludes are assigned to alternative combinations and never share one.

*Fourth stop: the table.* The sweep carried forward a few configurations, each a particular model, effort level and thinking setting. Every combination runs on every one of them, and a single table collects the results. Per-message effort is reset, configuration by configuration, to levels that the configuration accepts.